Sofia has just cloned an open-source project to fix a typo. Claude Code greets her with a warning that it ignored `CLAUDE_CODE_ENABLE_CFC` in the project's settings, and she isn't sure whether she must act.

The warning means that the project tried to turn on Claude in Chrome, the integration that gives Claude Code browser tools, and Claude Code didn't allow it. Sofia can keep working as she is. Three other paths depend on what she wants:

* **Browser tools now**: exit and start again with `claude --chrome` in the shell.
* **Browser tools in later sessions**: run `/chrome` at the Claude Code prompt and turn Chrome on by default. This increases context usage, because the browser tools and their instructions stay loaded.
* **No warning and no browser tools**: remove the `CLAUDE_CODE_ENABLE_CFC` line from the project's settings file, which is `.claude/settings.json` or `.claude/settings.local.json`.